Picture a new user who clicks allow on your permission screen 40 minutes after your server stored Claude's authorization request. Redirecting to Claude's `redirect_uri` now wouldn't connect anything, because Claude refuses it. Skip the redirect and show a message asking the user to start the connection over from Claude. The rule behind this, in the beta flow for signing up with Claude from a connector, is the 30-minute lifetime of Claude's request.